The Embed Meetings guide is a use-case document in the Zoom plugin, which sits in the partner-built folder of Anthropic's knowledge-work-plugins repository on GitHub. It explains how to use the Zoom Meeting SDK to place complete Zoom meetings, with Zoom's own UI and features, inside a web or mobile application. Under the skills needed for this work, the guide lists zoom-meeting-sdk and marks it as the primary one.